**Warning the whole team before a rollout**

Darnell administers developer tools at a large retailer. He wants a script to run after every file edit in Claude Code, and he needs to know what to tell staff first.

A hook in a broad Claude apps gateway policy does this. A policy is a set of Claude Code settings in `gateway.yaml` delivered to the developers it matches:

```yaml
managed:
  policies:
    - match: {}
      cli:
        hooks:
          PostToolUse:
            - matcher: "Edit|Write"
              hooks:
                - { type: command, command: /usr/local/bin/audit-edit.sh }
```

Pushing a new hook, or any `env` variable that triggers the security approval dialog, makes every matching developer see that dialog in their interactive sessions. A session already running shows it on the next hourly poll. Otherwise it appears at the developer's next interactive startup. Declining exits the session. Hook commands run on developer machines, so the path must exist on every client OS in the policy.